**Reply to a colleague: can our Claude Code telemetry stop a prompt or show us the session?**

Hi Dana,

You asked two things about the telemetry we collect, and each answer points to a different feature.

First, what we have today. Claude Code monitoring and Cowork's OpenTelemetry logging push a stream of per-event telemetry to the collector our team runs. It arrives as people work, and it includes token, cost, and host metadata.

*Stopping a prompt.* The feature built for that is inference hooks. With hooks, our AI security server would receive every governed prompt ahead of inference and could refuse it in real time. You suggested the Compliance API (the `/v1/compliance/*` endpoints for audit and governance data) as the blocking mechanism, but it doesn't sit inline. It fetches records once the activity has already happened. What it offers in exchange is depth: compared with inference hooks it returns richer data, for example organization settings and full non-text files.

*Reading what happened in a session.* You're right that OpenTelemetry logging is able to capture prompts and responses. Anthropic's recommendation for getting the content of Cowork and Claude Code sessions is still the Compliance API. It hands back retained transcripts, per session, from Anthropic when we ask for them, and the Compliance Access Key we already hold is the right key type, provided it has the relevant scope. We're on Claude Enterprise, which matters here, since the session endpoints serve Claude Enterprise data only.

My proposal is to leave the collector in place for live metadata, evaluate inference hooks for denial before inference, and pull transcripts through the Compliance API.

Sam